**A white-label portal with no room for vendor names**

Regional bike shops license a repair-booking portal and put their own logos on it. The developer has added an agent that drafts repair estimates, and the shops want customers to see only the shop's name. She has been holding space in the footer for a credit line, assuming that one is mandatory.

That space can be released. For partners integrating Claude Managed Agents, the beta product behind her agent, Claude branding is optional, so a portal that never mentions Claude is acceptable.

The rules start to matter once the product refers to Claude. If a shop later asks for a credit, the allowed forms are "Claude Agent", "Claude" within a menu already labeled "Agents", and "{YourAgentName} Powered by Claude" for an existing agent name. Names such as "Claude Code" and "Claude Cowork" are not allowed.